**Reference: The 20 Tools of the CodeWords Plugin for Claude**

CodeWords, a Claude marketplace plugin for building automation workflows and websites from conversation, provides 20 tools. Sorting them by the words in their names gives three themed groups and one remainder.

**Service tools (7).** This is the largest group:
- `edit_service`
- `deploy_service`
- `validate_service`
- `view_service_code`
- `list_service_implementations`
- `set_active_implementation`
- `list_user_services`

Six of the seven names contain the word "service". The exception is `set_active_implementation`, which shares the word "implementation" with `list_service_implementations`.

**Workflow tools (5).** Two names begin with an action verb applied to a workflow, and three begin with `get_workflow_`:
- `run_workflow`
- `cancel_workflow`
- `get_workflow_requests`
- `get_workflow_logs`
- `get_workflow_output`

**User secret tools (4).** The verbs in this group are list, get, set, and delete. Only the list tool uses the plural "secrets":
- `list_user_secrets`
- `get_user_secret`
- `set_user_secret`
- `delete_user_secret`

**Other tools (4).** The last four names refer to neither services, workflows, nor secrets:
- `consult_docs`
- `search_templates`
- `run_code`
- `todo_write`

A few names are easy to confuse across groups. CodeWords has two tools that start with `run_`, namely `run_workflow` and `run_code`. It has two that start with `set_`, namely `set_active_implementation` and `set_user_secret`. Three start with `list_`: `list_service_implementations`, `list_user_services`, and `list_user_secrets`.